**Q: Rust. Tool errors with Claude. Which runner hook do I use to catch them?**

None exists, because the Claude Rust SDK doesn't include a tool runner. That beta helper, which executes tools when Claude calls them and wraps failures as tool results, is available in the Python, TypeScript, C#, Go, Java, PHP and Ruby SDKs.

In Rust you use the manual tool-use loop instead. Your own code handles the tool calls, the tool results and the conversation state, so dealing with a failed tool happens in that loop as well. The manual loop is also the recommended route in any language when you need human-in-the-loop approval, custom logging or conditional execution.